**How to Collect Release History for a Zoom SDK Upgrade**

These instructions follow the SDK Upgrade Workflow (Changelog + RSS), a reference in the partner-built Zoom plugin of the anthropics/knowledge-work-plugins repository. They cover the groundwork that comes before any upgrade planning.

**Gather four inputs.** Record the product and platform, for example `Meeting SDK Android`, `Video SDK iOS` or `Contact Center Web`. Note the version currently running in production. Choose a target version, which is usually the latest stable release in the changelog. List the critical features the integration uses, such as custom UI, raw data, recording, chat, live transcription or token flow.

**Fix the lane.** A lane is one exact product-and-platform pairing. Confirm it before collecting any releases, and do not mix lanes: Meeting SDK Web and Meeting SDK iOS must be treated separately.

**Find the feed.** The workflow's canonical source is https://developers.zoom.us/changelog/. Filter that changelog by product and platform, find the RSS link for the filtered lane, and collect releases from that feed only. When it is unclear where the feed is, open the filtered changelog page, look for the RSS icon or link, and confirm that the feed's entries belong to the same product/platform lane.

**Build the release ledger.** Collect every release after the current version up to and including the target, so the current version is excluded and the target is included. For each entry, capture five things:

- version
- release date
- release URL
- breaking or deprecated notes
- required migration actions

Sort the upgrade steps in ascending version order.